**Q: What gets saved when I click thumbs down on a Claude reply? Just that one answer?**

The whole related conversation is saved, not only the reply you rated. When you give feedback with the thumbs up/down button in a consumer Claude product (Claude Free, Pro or Max, and Claude Code used from those accounts), Anthropic stores the entire related conversation, along with any content, custom styles or conversation preferences. It stays in Anthropic's secured back-end for up to 5 years. This applies to a thumbs up as well as a thumbs down. Raw content from connectors such as Google Drive isn't part of the feedback data, though it may be included if it was directly copied into the conversation.